**Q: I assumed that keeping Claude Code from writing to .env or /etc means writing a shell script. Is that how the plugin-dev toolkit does it?**

Not in its Security Validation pattern. "Common Hook Patterns", a reference in the hook-development skill of Anthropic's plugin-dev plugin, blocks dangerous file writes with a prompt-based hook, meaning the check is written as instructions in a `"prompt"` string. The hook sits on the `PreToolUse` event with matcher `"Write|Edit"`. Its prompt passes in `$TOOL_INPUT.file_path`, lists three things to verify (not in /etc or system directories, not .env or credentials, no '..' traversal) and asks for 'approve' or 'deny' back.

```json
{
  "PreToolUse": [
    {
      "matcher": "Write|Edit",
      "hooks": [
        {
          "type": "prompt",
          "prompt": "File path: $TOOL_INPUT.file_path. Verify: 1) Not in /etc or system directories 2) Not .env or credentials 3) Path doesn't contain '..' traversal. Return 'approve' or 'deny'."
        }
      ]
    }
  ]
}
```